**Q: We're building an integration that pulls the files attached to a Zoom Contact Center engagement. What permission is that under?**

The classic OAuth scope for it is `contact_center_attachment:read:admin`. Its description is "View your contact center attachment information", and exactly one API is associated with it: Get an engagement's attachments. The scope is listed in the Contact Center group of the classic OAuth scopes reference in the Zoom plugin's oauth skill, found at `partner-built/zoom-plugin` in anthropics/knowledge-work-plugins. That reference pairs each Zoom scope name with the APIs associated with it, and for this scope the list ends after the engagement attachments call.